**Generating a status report from an activity log with a Skill**

To turn an activity log into a daily status report that follows an uploaded Skill (a packaged procedure), a Claude API request needs the Skill's ID, the required code execution tool, and a short prompt. The Anthropic Python SDK code below assumes an `anthropic.Anthropic()` client, a `skill` object returned by `client.skills.create`, and an `activity_log` string. These pieces go to `claude-opus-5` in one standard `client.messages.create` call.

```python
response = client.messages.create(
    model="claude-opus-5",
    max_tokens=4096,
    container={"skills": [{"type": "custom", "skill_id": skill.id, "version": "latest"}]},
    tools=[{"type": "code_execution_20250825", "name": "code_execution"}],
    messages=[{
        "role": "user",
        "content": f"Generate the daily status report from this activity log:\n\n{activity_log}",
    }],
)
```